`/plugin add <source>` doesn't add anything in a Claude Code session. It only opens the `/plugin` panel on the **Discover** tab. A marketplace, the catalog that Claude Code installs plugins from, is added with a longer command typed at the Claude Code prompt:

```text
/plugin marketplace add <source>
```